**New developer here. What's a quick way to start building with Claude Managed Agents?**

Use the latest version of Claude Code, which includes a built-in skill named `claude-api`, and give Claude this prompt:

```
start onboarding for managed agents in Claude API
```

That route is the one Jess Yan, product manager for Claude Managed Agents, points developers to in her article "Product development in the agentic era." Managed Agents is a suite of composable APIs for building and deploying cloud-hosted agents at scale, and it was in beta when she wrote. Note the version condition: she specifies the latest version of Claude Code together with its built-in `claude-api` skill.